**I'm new to working with coding agents. I read that Claude changed what pull requests look like at Anthropic. Smaller ones, so more CI runs?**

Yes, that matches Sachin Malhotra's account in his September 14, 2026 article on Anthropic's test impact analysis service. He wrote that the shape of pull requests (PRs) at Anthropic changed over time because Claude preferred smaller, more granular PRs. That shift translated into more continuous integration (CI) jobs in a given day. Malhotra also draws a testing conclusion from it: he calls the move toward small PRs "another good reason not to run every test against every PR." Anthropic instead uses a service that selects tests for each change.